# Troubleshooting: an MCP tool shows an unexpected display name

**Applies to:** tools defined under the Model Context Protocol (MCP) specification, version 2026-07-28.

**Symptom:** you set a title inside the tool's annotations, but a client displays a different label.

```json
{
  "name": "find_resource",
  "title": "Resource Finder",
  "inputSchema": { "type": "object" },
  "annotations": { "title": "Look Up a Resource" }
}
```

**Cause:** a `Tool` definition has three places that can supply a display name, and they are ranked. The top-level `title` comes first, `annotations.title` comes second, and `name` comes last. In the definition above, "Resource Finder" takes precedence over "Look Up a Resource".

**Fix:** edit the top-level `title`, or remove it so that `annotations.title` becomes the highest-ranked value present. With both titles absent, the display name falls back to `find_resource`.

**Check the property name:** the `annotations` field holds a `ToolAnnotations` object, which defines five optional properties. The only string among them is `title`, an optional human-readable title for the tool. The remaining four, `readOnlyHint`, `destructiveHint`, `idempotentHint` and `openWorldHint`, are booleans about behavior. A label meant for the annotations belongs under `title`.

**Related symptom:** the label appears as expected but does not match what the tool does. All `ToolAnnotations` properties are hints that may not describe the tool faithfully, and descriptive ones such as `title` are explicitly included. When the server is untrusted, a client should never use its annotations, including the title, to make tool use decisions.